**The Claude Code binary bundled with the Agent SDK**

The Claude Agent SDK, the package for embedding Claude Code's agent loop in an application, ships with a native Claude Code binary in both its TypeScript and Python versions. Because the binary is included, most installs of the SDK work without installing Claude Code separately. This is not true of every install: some still need a separate Claude Code install.